**A local component and a recipe runner**

One Claude marketplace plugin for data workflows is made of two parts whose names differ only in capitalization. The part that runs on the user's own computer is called Recipe360. The part that takes a person's recipes, meaning their repeatable data workflows, and runs them through that component is called recipe360. Both are included in the plugin that the marketplace lists as Recipe360.